**`sandbox.allowManagedExcludedCommandsOnly` (Claude Code managed setting)**

`sandbox.allowManagedExcludedCommandsOnly` is a managed setting for the Claude Code sandbox. It was added in Claude Code 2.1.345, released on December 10, 2026. With this setting, only admins can exclude commands from the sandbox. Running `claude --version` shows whether an installation has reached that version.